A colleague tells the developer of a bicycle-repair chat that the Claude API can remember a conversation so the app need not resend it. The developer's plan is to guess at a parameter, pass in the app's own session ID and see what happens.

The feature is message threads, requested through the `thread` field, and guessing is the wrong approach. The field has documented request shapes that the code should follow. Several other points need checking before rollout:

- A thread holds some request fields fixed, which can clash with changing a setting mid-conversation.
- Some features are unsupported on a thread.
- Threads have errors of their own.
- An SDK helper for threads exists.

One item is a decision and not a coding task. A thread has data retention terms, and the developer has to read them and choose to accept them before adopting it.